PHP's `Bedrock\Client::withCredentials` and Ruby's `Anthropic::BedrockClient.new` each create an Anthropic SDK client for Claude on Amazon Bedrock's `bedrock-runtime` endpoint. The PHP method takes four named arguments, where `securityToken` is the AWS session token:

```php
use Anthropic\Bedrock;

$client = Bedrock\Client::withCredentials(
    accessKeyId: getenv('AWS_ACCESS_KEY_ID'),
    secretAccessKey: getenv('AWS_SECRET_ACCESS_KEY'),
    region: 'us-west-2',
    securityToken: getenv('AWS_SESSION_TOKEN'),
);
```

The Ruby constructor can be called with no arguments. PHP's `messages->create` uses `maxTokens`, with the text in `$message->content[0]->text`. Ruby's `messages.create` uses `max_tokens`, with the text in `message.content.first.text`. Models numbered 4.6 or lower call for the last major SDK version before API version `2026-10-21`.